A test engineer named Tomás attaches a log file to a Code session in Claude Desktop that runs over SSH on a Windows machine, and Claude's file tools can't open it. His colleague does the same thing on a Linux server and has no trouble.

Their organization sets `blockReadsOutsideWorkingDirectories`, the Claude Desktop managed setting that limits reads outside the session's working directories. In an SSH remote session, Claude Code runs on the host and the key is evaluated on that host. Files that a user attaches normally stay readable with this key set, which explains the colleague's result.

Windows hosts are the exception. There, the key keeps both attachments and the session's plugin files outside the reach of Claude's file tools. Tomás sees that exception at work, and the same applies to the plugin files in his session.